Every catering quote at an events-kitchen company follows the same procedure for portions, staffing and markup. A developer wants to package that procedure as files that an agent can use. She hopes to add one of Anthropic's ready-made packages too, as seen in the hosted guide's examples. The agent runs on a self-hosted Claude Managed Agents server.

The feature is skills, and on a self-hosted server they come from custom skills that the developer uploads. The prebuilt skills in the examples of the hosted Skills guide aren't available there, so anything she wanted from one needs a custom skill of her own.

Layout matters as well. Each skill's files stay in one top-level folder, as in `my-skill/SKILL.md`. Her quoting procedure therefore goes in `catering-quotes/SKILL.md`, with any other files for that skill inside the same `catering-quotes` folder.